`bundles.list()` in the Python SDK returns an organization's Claude Tag Bundles, newest first, in a form that a `for` loop can walk. A Bundle is a named set of access for Claude in Slack, and its ID starts with `capp_`. The loop below prints each ID and name, fetching more pages automatically as needed:

```python
client = anthropic.Anthropic()

bundles = client.beta.organization.claude_tag.bundles.list()

for bundle in bundles:
    print(f"{bundle.id}: {bundle.display_name}")
```

The call belongs to the Claude Tag API, which is in beta and limited to Claude Enterprise organizations.